A bootcamp instructor is preparing a class demo. He copied an example project line for line, followed every step in its instructions, and it still fails on his machine.

The example is a Zoom Rivet sample, and the "Rivet Common Issues" guide in the partner-built Zoom plugin of Anthropic's knowledge-work-plugins repository names this case "Sample parity mismatches": following a sample exactly still fails in your own environment. The guide gives three checks.

First, normalize the env key names, the names of the environment variables, to your project's standard. Second, reconcile the assumptions in the sample's README with the current TypeDoc signatures, so that what the README expects agrees with the current signatures. Third, verify that the module's auth type is aligned, comparing Client Credentials, User OAuth and S2S. The instructor should work through all three before presenting the demo.